One ceiling on Claude API usage counts money over a month, while another counts traffic over a minute. The monthly cap on cost is called a spend limit. The per-minute caps, which apply to requests (RPM) and to tokens (TPM), are called rate limits. Neither kind stands alone: the Claude API organizes its limits into usage tiers, and each tier includes both a spend limit and rate limits.